**Which memory command handles which file operation**

To read a file or list a directory in its memory, Claude sends `view` with a `path`. Writing a new file, or overwriting one, is `create` with `path` and `file_text`. Swapping text uses `str_replace` (`path`, `old_str`, `new_str`), and adding text at a given line uses `insert` (`path`, `insert_line`, `insert_text`). Removing a file or directory is `delete` with `path`, while moving or renaming a file is `rename` with `old_path` and `new_path`. These six make up the client-side Claude API memory tool, `memory_20250818`, which a Claude Cookbook tutorial dated May 22, 2025 called beta.

```json
{"command": "view", "path": "/memories"}
{"command": "create", "path": "/memories/notes.md", "file_text": "..."}
```